Axe Accessibility is a plugin that appears in the Claude marketplace on claude.com. Its listing describes it as Deque's accessibility toolkit for coding agents. The plugin bundles the Axe MCP Server, which runs on the user's computer, with four skills that cover setup, usage, auditing and the generation of accessibility instructions for a repository.